At a drone-survey firm, anything that goes wrong with the roof-inspection report writer gets the tag "Claude broken" and is emailed to one vendor contact. The developer wants a better sorting rule. The writer runs on Claude Models on Google Cloud (Anthropic managed), which is the Claude API operated by Anthropic and reached through the firm's Google Cloud project.

Two kinds of trouble that share that tag have different owners. An access problem is a matter for Google Cloud Support (https://cloud.google.com/support), which also handles the Google Cloud account and billing. An API error is a matter for Anthropic Support (https://support.claude.com/en/articles/9015913-how-to-get-support), which handles Claude itself, including models and rate limits.

The developer can replace the single tag with two, "access" and "API error", and attach the matching support address to each so that whoever is on duty contacts the right team first.